**I heard `/claude-api managed-agents-secure` in Claude Code rewrites my Managed Agents config to lock it down. Is that right?**

No, it leaves your configuration as it is. The command, added in Claude Code 2.1.304, takes a Managed Agents agent's settings and compares them with the security guide that Anthropic has published. It does this "without changing anything," in the changelog's words. What you get from it is the comparison, and any edits to the agent's settings remain a separate step for you to make. You run it inside Claude Code like this:

```
/claude-api managed-agents-secure
```